Claude Code 2.1.332 made several additions for VS Code. A warning now appears when restoring a conversation with `/rewind` in the side bar stops a self-paced `/loop`. The rows of Manage plugins show the installed version. A notification is shown in more cases when closing a proposed diff leaves the edit unapplied.